Reconstructing why Claude lost access to a booking system from Slack, a developer at a yacht charter company finds a deleted-rule record with no login named in it.

In Claude Tag's Activity Feed, a rule is a domain entry or the hosts and paths that get a Bundle credential. A rule event that does not name its credential can be traced:

1. Find the `ccr_agent_proxy_rule_created` event with the same `rule_id`, if the feed recorded one.
2. Read its `injected_credential_id`. A domain entry's event leaves that field unset.
3. Look for a later `ccr_agent_proxy_credential_rotated` event with that ID in `previous_credential_id`. Its `credential_id` is the credential's new `id`.

Step 1 fails for rules created while the Compliance API was off. The Claude Tag API is in beta, for Claude Enterprise organizations only.